An energy company's MCP tunnel host for Claude Enterprise has no access to `api.anthropic.com`, and the engineer considers copying in the company certificate authority (CA). The "your own CA" option fits, with a CA made for this tunnel only. The company CA stays out, because anyone who can read `data/` on Docker Compose, or the namespace's Secrets on Kubernetes, can read the CA key.

In a new, empty directory, run:

```bash
(umask 077; openssl req -x509 -newkey ec -pkeyopt ec_paramgen_curve:secp384r1 \
  -pkeyopt ec_param_enc:named_curve -nodes -sha384 -days 1825 -keyout ca.key -out ca.crt \
  -config <(printf '%s\n' '[req]' prompt=no distinguished_name=dn x509_extensions=ca \
    '[dn]' 'CN=MCP Tunnel CA' '[ca]' basicConstraints=critical,CA:TRUE,pathlen:0 \
    keyUsage=critical,keyCertSign,cRLSign subjectKeyIdentifier=hash))
```

This CA lasts 5 years. Replace it more than 90 days before it expires.